Code suggestions in an editor plugin appear progressively as the Claude API streams them. Now and then a suggestion stops mid-function, and the plugin, which listens only for incoming text, leaves the fragment in the developer's file with no notice.

One possible cause is a refusal that arrived partway through the response. In a stream, the signal is in the `message_delta` event: its `delta` holds both `stop_reason` and `stop_details`. The plugin needs a handler for that event. When `stop_reason` in the `delta` is `refusal`, it should remove the text shown so far, since blocks produced before a refusal are incomplete, and it must not run any tool call from that response. From `stop_details`, the plugin can display `explanation` to the user and branch on `category`. Both are `null` when the refusal maps to no named category.